An extraction job sends product sheets to claude-sonnet-5-6, turns citations on for each sheet, and gets back structured output with almost no attribution. A likely thing to inspect is the output instruction. When the prompt restricts the reply to JSON alone, citations might be scarce or absent even though they are enabled. This caveat applies to `search_result` blocks, the Claude API content blocks that make a developer's documents citable, on the models that support them.